**A clean History row that hides unfinished work**

A run can hit a blocked network request, lack a connector tool it needed, or leave part of the job undone, and its **History** row may still show no error. Those problems surface in the transcript, which you read by opening the run. As long as Claude Code reported no failure when the session ended, the run counts as **Succeeded**. This applies to cloud scheduled tasks in Claude Code, the research preview feature earlier known as routines.